An operations director at a small machine shop is looking for an AI assistant setup that covers everyday plant paperwork, and she wants to know how much support would come with it. Claude for Manufacturing is a plugin in Anthropic's claude-plugins-official repository on GitHub. Its skills cover the work a plant runs on: quoting make-to-order jobs, writing nonconformances and 8Ds, diagnosing breakdowns and reporting the morning numbers. Underneath them sits one dataset joined from the systems and exports the plant already has.

On support, the plugin's README is explicit. Claude for Manufacturing is a reference implementation that is not actively maintained or monitored, and it does not accept contributions. Issues and pull requests may not receive a response. The project is provided AS IS, without warranty. She can install it from the Claude plugin directory and start by saying "set us up".